**Q: I've got an IAM user and `AWS_BEARER_TOKEN_BEDROCK` exported in my shell. That should be plenty of auth for Anthropic's Terraform provider on Bedrock, yes?**

Both of those need to change. With `platform = "bedrock"`, the setting for Claude Managed Agents on Amazon Bedrock, the `anthropics/anthropic` provider (in beta) stops if the `AWS_BEARER_TOKEN_BEDROCK` environment variable is set. Clear it before running Terraform:

```bash
unset AWS_BEARER_TOKEN_BEDROCK
```

The identity matters as well: Terraform has to run as an IAM role, not as an IAM user. Switch to a role for these runs. The provider block itself needs `platform = "bedrock"`, `aws_region` and `aws_account_id`, and it omits `organization_id`.